The egress proxy log or firewall log lets a security reviewer verify that a self-hosted Claude Managed Agents server stays within its documented destinations, such as the inference provider, the database, and allowed MCP servers. First record the hosts that your deployment uses for each destination. Then search the log for any host missing from that record. The documented destinations describe the server only, so traffic from workers, which run agent commands in sandboxes, is a separate matter.